A junior bookkeeper is nervous about asking Claude to fix swap pricing, fearing it will rewrite ledger values the moment she describes the problem. The tres-asc845-swap-reprice-skill in the TRES Finance plugin for Claude Code sets a firm rule on this point: "Never run mutations without explicit user confirmation." A mutation is a GraphQL call that changes data in TRES Finance.

Claude first shows the reprice plan. Only after the bookkeeper confirms does it execute `setManualFiatValue` for each inflow subtransaction, meaning each received leg of a swap. The values come from `reprice_mutations.json`, a file of ready-to-execute variables that the skill's orchestrator script, `orchestrate_reprice.py`, writes together with the plan. If she never confirms, the skill does not allow Claude to run the mutations.